**Reading the reply to a role listing**

Code that handles a role listing from the Claude Compliance API has three things to read at the top level of the JSON: an array holding the role objects, a true-or-false flag about further records, and a token that is a string or null. In the response of List Compliance Roles (`GET /v1/compliance/organizations/{org_uuid}/roles`), these are named `data`, `has_more` and `next_page`, in that order.